**Troubleshooting: List Eligibility Lists (Claude API, beta)**

These entries cover `GET /v1/user_profiles/eligibility_lists`, which lists the published versions of an eligibility list, newest first. Before anything else, confirm that your platform is one that Anthropic has approved for this endpoint, because no other platform can call it.

**The response contains no versions.** Check the `policy` query parameter. It must be the policy attestation key that names the list, for example `efs_edc_20261119`. When the value names no list, no versions come back, so a mistyped key shows up as an empty result. The parameter is required.

**Older versions are missing.** You may be looking at only the first page. A request without the `page` parameter returns page one. Take the `next_page` cursor from that response and send it as `page` in the following request. All results have been read once `next_page` is `null`.

**The call fails with HTTP 503.** Read `error.details.error_code` in the response body. The code specific to this endpoint is `authorization_check_unavailable`, which comes with status 503. Error handling should not stop at that code, since this method, like any other, can also return the general HTTP errors.

**You are unsure which headers to send.** The documented request for this beta endpoint includes these two:

```
anthropic-version: 2026-10-21
anthropic-beta: platform-efs-attestation-2026-11-05
```

Compare both values character by character with what your client sends. An `anthropic-workspace-id` header is also accepted and is optional in the endpoint's header list.